`stream.get_final_message()` returns the completed message of a streamed Claude API turn in the Python SDK, and a manual tool loop runs its tools from that message. The call belongs inside the `with client.messages.stream(...)` block, after the events have been iterated. Tool calls are the `tool_use` blocks in `response.content`, each exposing `block.id`, `block.name` and `block.input`. An assembled input still needs validation before it is used.

```python
with client.messages.stream(
    model="claude-opus-5-6",
    max_tokens=64000,
    tools=tools,
    messages=messages,
) as stream:
    for event in stream:
        if event.type == "text":
            print(event.text, end="", flush=True)
    response = stream.get_final_message()

tool_uses = [b for b in response.content if b.type == "tool_use"]
```